Claude's centralized management console, announced in beta on November 5, 2026, introduces two roles: parent organization owner and parent organization admin. The console sits at admin.claude.com and belongs to the parent organization, meaning the entity that represents a company across its Claude Enterprise and Claude Platform organizations, which is the level both role names refer to.